**Opting an organization in to sharing training data with Anthropic**

Some organizations using Claude Code want to contribute materials for Anthropic to train on. An organization admin can expressly enroll the organization, and Anthropic may then use what is provided to train its models. Enrollment is open only to customers of Anthropic's own first-party API. Teams that reach Claude through Amazon Bedrock or through Google Cloud's Agent Platform are not eligible. The name of this opt-in arrangement is the Development Partner Program.